**First step for MCP Tunnels on Kubernetes**

*Deploying MCP Tunnels with Helm. Do I write values.yaml from scratch?*

There's no need to. Begin by downloading the chart's default values file:

```shell
helm show values \
oci://us-docker.pkg.dev/anthropic-public-registry/charts/mcp-tunnel \
--version 0.1.0 > values.yaml
```

This saves the defaults for version 0.1.0 of the `mcp-tunnel` chart into `values.yaml`. The file includes comments explaining each field, so you can read what a setting does as you edit it. Fetching it is the first step in a Helm deployment of MCP Tunnels, the private beta feature that connects Claude to MCP servers in your private network. The next step is adding your routes to that file.